**Linking a membership to a group resource in Terraform**

When an RBAC (role-based access control) Group is declared as an `anthropic_beta_rbac_group` resource, a membership can take the group's ID from that resource's `id` attribute instead of a typed value:

```terraform
rbac_group_id = anthropic_beta_rbac_group.example_beta_rbac_group.id
```

The User, by contrast, can be given as a literal string, here a sample ID starting with `user_`:

```terraform
user_id       = "user_01WxYzAbCdEfGhJkMnPqRsTu"
```

These two lines form the body of the example usage for the `anthropic_beta_rbac_group_member` resource in the Anthropic Terraform provider, which is in public beta.